**Q: Claude Code's watch skips our review bot's comments on GitHub. I assume I add it using the full name with `[bot]` on the end?**

No, leave that suffix off. A watch is Claude's ongoing work on a pull request, started after `/ship`'s review or by `/steward`. If Claude skips a review bot's comments, add the bot by typing `/steward +` and its name. On GitHub, the name is the bot's username without `[bot]`.

The name depends on the host, so the rule changes if you also work on GitLab. There, you give the username of a project member or GitLab Duo. A session with a limited watch, such as one that uses a Claude API key or Amazon Bedrock, doesn't support adding a bot.